**Q: Can I do all my organization admin work and run Managed Agents through the same Anthropic SDK I use for messages?**

Managed Agents, yes; admin work, mostly. Anthropic's client SDKs are general-purpose clients for the Messages API, and they also cover Claude Managed Agents, the option that runs agents in Anthropic's managed infrastructure. Their Admin API coverage is broad but incomplete: they handle most of the Admin API, not all of it, so confirm that the specific admin operation you need is included before depending on the SDK for it. The client SDKs come in eight languages: Python, TypeScript, C#, Go, Java, PHP, Ruby, and Rust. The Rust SDK is in beta.